**Q: Can we just hand everyone one API key for our cloud provider when we roll out Claude Desktop company-wide? It seems simplest.**

Shared keys (a bearer token, service account key, or API key) are meant for a proof of concept with a single team. They don't give each user an identity at the provider, and per-user sign-in does.

Claude Desktop on 3P, where the app runs inference through a third-party provider you configure, has four ways for users to authenticate to that provider: per-user sign-in inside the app, a credential helper, your own authenticating proxy or gateway, or a shared key. If you plan to use the Enterprise Admin Console, note that it doesn't offer static keys or bearer tokens.